Aiko maintains the booking software of a climbing gym. She is adding a tool of her own to a Claude agent and would like to label it "check class times!", with spaces and an exclamation mark. Before applying her Terraform plan, she checks whether that label fits the rules.

It does not. In the `anthropic_beta_bedrock_agent` resource of the Anthropic Terraform provider, which describes a Managed Agents agent on Amazon Bedrock, `tools.custom.name` is a unique name for the custom tool. It is 1-128 characters long and made of letters, digits, underscores and hyphens. Spaces and exclamation marks are outside that set.

Aiko joins the words with underscores and makes sure that no other tool has the same name:

```terraform
tools = [{
  custom = {
    name        = "check_class_times"
    description = "Returns the times of climbing classes."
  }
}]
```